A case that every variant in an eval fails, with a 0% pass rate throughout, is more likely to be broken than to be difficult. One way to investigate is to feed the case's own gold (reference) answer to the grader and see whether it passes. Every case should come with at least one answer that does. In an eval audit, this requirement is the check that a reference solution exists and passes.